Bidding ends, and an online auction assistant written in Python for Claude Opus 4.8 must stop offering `place_bid`. The developer's first draft filters that entry out of the `tools` list, which invalidates the whole prompt cache.

Mid-conversation tool changes (beta) leave `tools[]` untouched. The change travels in the conversation instead: the application appends a message with `"role": "system"` to `messages[]`, and its content holds a `tool_addition` or `tool_removal` block.

```python
messages.append({"role": "system", "content": [
    {"type": "tool_removal", "tool": {"type": "tool_reference", "name": "place_bid"}},
]})
```

Position matters for removals. The message must be the last one in `messages` or sit immediately before an assistant message. The request needs the beta header `inline-tools-2026-09-15` or `mid-conversation-tool-changes-2026-07-01` (the only one on Bedrock Mantle and Vertex), and the SDKs type these blocks on `client.beta.messages`. Claude Sonnet 5 does not support the feature.